**`external_storage_in_use` on a draining bucket**

`external_storage_in_use` comes back with a 400 error on the first Admin API delete call for an External Storage whose status is `draining`. The External Storage is Anthropic's record of a customer-owned Amazon S3 bucket in Enterprise Frontier Safeguards (EFS, beta), and `draining` means the bucket has been detached from its last workspace. After this error, get the External Storage and read `status.removal_started`. A value of `false` means the error's message says what to do. A value of `true` means the removal can't be undone.